**Can I bring my Claude for Government Web history into the desktop app?**

*I've got months of chats and several projects in Claude for Government Web, including a couple that teammates shared with me. We're switching to Claude Desktop. Does all of it move across?*

Your own chats and projects can be copied into Claude Desktop, but projects that other people shared with you do not come over. The import only copies your work rather than moving it.

Two conditions apply before you start. Claude Desktop has to be up to date, and the work email you use in Claude Desktop must be the same one you used on the web app. With both met, begin in Settings under **Import and export**.